Hana tried her new Claude API prompt on whatever question came to mind over lunch, and the reply looked fine. Her teammate asked whether actual visitors to their trivia and how-to site would ask anything like it, and she had no answer.

The second step of a prompt evaluation workflow addresses this: create an eval dataset. An eval dataset is a collection of sample inputs that represent the kinds of questions or requests the prompt will handle in production. Each input gets interpolated into the prompt template, filling a placeholder such as `{question}`. Claude Academy's example for a general question-answering prompt uses three entries: "What's 2+2?", "How do I make oatmeal?" and "How far away is the Moon?" Hana should pick inputs that resemble what her own users will send.